`create_eval` and `start_eval` are two tools in the Woodstitch plugin (Woodstitch — Human TTS & Voice AI Evals), a Claude marketplace plugin for blind human judging of text-to-speech audio. The `create_eval` tool creates a listening study and prices it, and there is no charge for this. The `start_eval` tool spends account credit, up to the quote that the user approved. Both are among the tools that act on the user's account.